# Authority and position in a Claude request

The position of text in a request tells Claude how much weight to give it, and mistakes run in two directions.

One mistake grants too much authority. Claude follows a system message as the developer's own instruction. An instruction file that only the developer controls can safely go there, and a file the user expects Claude to follow can go in a user message. A different rule covers an `AGENTS.md`, a `CLAUDE.md` or stored memory that other people can change and that the user would not expect Claude to trust. Such text appears only inside a `tool_result` block, its first version included. It stays out of system messages and out of the text of user messages, and in new conversations it stays out of the top-level `system` field. Relocating it to a `tool_result` is a safety fix, and new conversations should start in that form.

The opposite mistake loses authority that was intended. Claude Sonnet 5.5 and Claude Haiku 5.5 are trained to resist prompt injection arriving through tool results. A system message placed directly after a tool result can therefore look like untrusted text to them and be ignored. When a user speaks while tools are running, the harness adds those words as a `text` block following the final `tool_result` in that same `user` message. Harness notices such as reminders travel separately, in a mid-conversation system message after that `user` message, and never share a block with the user's words.

Frequency matters too. On Claude Sonnet 5.5, the developer's own instructions and reminders can be ignored if they follow every tool result, so a harness should not attach one each time.